Before Claude can call a function in a developer's application, it needs to know what the function is called, what it does, and which arguments it takes. The Claude API carries those three things in `name`, `description`, and `input_schema`. A weather lookup written as a Python dictionary looks like this:

```python
weather_tool = {
    "name": "get_weather",
    "description": "Get the current weather for a given location.",
    "input_schema": {
        "type": "object",
        "properties": {
            "location": {
                "type": "string",
                "description": "City and state, e.g. San Francisco, CA",
            }
        },
        "required": ["location"],
    },
}
```

Passing it as `tools=[weather_tool]` to `client.messages.create` makes it a user-defined client tool.